**Handover memo: taking over billing for our Claude API account**

Mateo, the Claude API account is yours starting Monday. These notes cover where the billing tasks happen.

*Changing the card.* The card on file belongs to me, so replace it first. Payment methods for a Claude API account are managed in the Claude Console, on the Billing page at `platform.claude.com/spending/billing`. Ours is a standard account, and standard accounts pay with major credit cards.

*Adding credits.* You buy API credits on that same Billing page. The smallest purchase the page allows is $5 USD, so a $3 top-up for a quick experiment is not possible. All payments are made in USD, and the Console also tracks usage if you want to see what we have consumed before deciding how much to buy.

*If finance asks for invoices.* Lena has said she would prefer invoices to card charges. Invoicing and other payment methods are something enterprise customers can arrange. While we remain a standard account, plan on paying by credit card. Enterprise pricing options are discussed with Anthropic's sales team at sales@anthropic.com.

*When a pricing question has no obvious answer.* Write to support@anthropic.com, which is the address Anthropic gives for additional questions about Claude API pricing.

| Task | Where it happens |
| --- | --- |
| Replace or update a card | Claude Console Billing page |
| Buy credits ($5 USD minimum) | Claude Console Billing page |
| Discuss enterprise pricing options | sales@anthropic.com |
| Ask a further pricing question | support@anthropic.com |